To try a model released last week, the two people behind a garden planning app forked their Java client library and added a line to its list of model names. Now they have a private fork to maintain.

The fork can be deleted, because the Anthropic Java SDK has no fixed list to extend. Its enum-like classes, including `Model` and `AnthropicBeta`, look like sets of constants but are not closed Java `enum` types. Every one of them has a factory method, `of(String)`, which takes any string. A model or a beta header that shipped after the installed SDK version can be built directly:

```java
import com.anthropic.models.beta.AnthropicBeta;
import com.anthropic.models.messages.Model;

Model model = Model.of("some-new-model");
AnthropicBeta beta = AnthropicBeta.of("some-new-beta-2026-01-01");
```

This route is mainly for the wait until an SDK release includes the value. Where a typed constant exists, it is preferable, since it brings auto-complete and deprecation warnings.